`experimental-claude-tag-2026-10-21` is the beta header for the Claude Tag API. The API is in beta, and only Claude Enterprise organizations can use it. Its operations include creating, listing, reading, updating and deleting the domain entries of a Claude Tag Bundle. A domain entry is a rule that allows or blocks Claude's network requests to the hosts that it names.